**Q: I'd love my MCP app widget to match the chat's look and fit the space it's been given, and maybe take over the whole screen for a big chart. What can it learn from the app around it, and can it ask for more room?**

Both are covered by the `App` class from `@modelcontextprotocol/ext-apps`, as the `build-mcp-app` skill in the `mcp-server-dev` plugin lays out. The application around the widget is called the host. `app.getHostContext()` and `app.onhostcontextchanged` bring information from the host to the widget: the theme, the host's CSS variables, `containerDimensions`, `displayMode` and `deviceCapabilities`.

To ask for a different presentation, the widget calls `app.requestDisplayMode({mode})`. The modes it can request are `inline`, `pip` and `fullscreen`.